# How Approval Routing Works in Step 5 of vendor-agreement-review

This how-to follows Step 5 of the vendor-agreement-review skill in the commercial-legal plugin of Anthropic's claude-for-legal GitHub repository. The steps are the ones the skill tells Claude to take.

1. **Open the escalation matrix.** It lives in the practice profile, `~/.claude/plugins/config/claude-for-legal/commercial-legal/CLAUDE.md`.
2. **Check three inputs against it.** These are the contract dollar value, the presence of any critical issues, and any automatic-escalation triggers such as unlimited liability or IP assignment.
3. **State who must approve**, using this template:

```markdown
## Approval routing

Based on [dollar value / issue severity], this agreement requires:

- [ ] **[Name/role]** approval — [reason]
- [ ] **Business owner sign-off** on [specific commercial term they should weigh in on]

**Recommended next step:** [Send redlines to counterparty | Escalate to GC before
responding | Get business input on commercial term X before legal responds]
```

4. **Check the user's role before redlines (proposed edits) go out.** Claude reads `## Who's using this` in the profile. If the Role is Non-lawyer, it warns: "Sending redlines is a legal act — the counterparty will treat every edit as our negotiating position." It then asks whether an attorney has reviewed the redlines.
5. **Prepare a brief if the answer is no.** The one-page summary covers the counterparty, agreement type, specific redlines proposed, the playbook positions behind each, the fallbacks, and what to ask the attorney before the package leaves. For finding a lawyer, Claude points to the user's professional regulator for a referral service: a state bar in the US, the SRA or Bar Standards Board in England & Wales, a Law Society in Scotland, Northern Ireland, Ireland, Canada or Australia, or the local equivalent.
6. **Wait.** The skill tells Claude not to proceed past this gate without an explicit yes.